**Who receives what you type while viewing a subagent**

Most built-in Claude Code commands still target the main conversation even when you are viewing the transcript of a subagent or a fork, the kind of subagent that inherits the whole conversation. Follow-up messages and skills are different, since both reach the agent you are viewing. One built-in command also draws its answer from the transcript on screen, provided you run v2.1.314 or newer, and that command is `/btw`.